**`url.split("/")[2]` gives me the hostname. Good enough for a URL policy?**

No. A URL policy for the beta browser toolset (Python and TypeScript SDKs) is the function that allows or refuses each `navigate` URL, and it should parse the URL the way the browser does. A plain string split can read a URL differently. For one thing, a browser treats `\` as `/` in a web URL.

Anthropic's example policy therefore replaces backslashes first and then uses a parser. Here `with_scheme` is the URL after a missing scheme has been added:

```python
try:
    parts = urlsplit(with_scheme.replace("\\", "/"))
except ValueError:
    return False
```

```typescript
const parsed = URL.parse(withScheme.replaceAll("\\", "/"));
```

Python's `urlsplit` comes from `urllib.parse`, and a `ValueError` means the URL is refused. The example itself isn't production grade.